The developer of a bakery franchise's back-office app has drafted a welcome email template and a function that computes a deadline for joining the company's Claude workspace on claude.ai. Neither piece is needed for the invitation itself.

For a Claude Enterprise organization, the Admin API endpoint `POST /v1/organizations/invites` sends the invitation email and returns the invite. The deadline comes back in `expires_at`, which the server assigns, so the app should store the returned value. The `role` must be `user` or `managed`.

```python
client = anthropic.Anthropic()

invite = client.organization.invites.create(
    email="newhire@example.com",
    role="user",
)

print(f"expires_at: {invite.expires_at}")
```

This Python SDK call needs an Enterprise Admin API key with `write:members`, plus `write:rbac_groups` when `role` is `managed`. It is unavailable to organizations whose identity provider provisions users automatically through JIT or SCIM.